**Worked example: adding a field to a `to_json` extraction**

A developer is prototyping an article summary tool with Claude on Amazon Bedrock. She uses the flexible schema approach from the Claude Academy course "Claude with Amazon Bedrock": a generic tool called `to_json` accepts any object, and the prompt says which fields to supply. Her prompt is the course's example, in which `{result["text"]}` stands for the article's text:

```
Analyze the article below and extract key data. Then call the to_json tool.

<article_text>
{result["text"]}
</article_text>

When you call to_json, pass in the following structure:
{{
    "title": str # title of the article,
    "author": str # author of the article,
    "topics": List[str] # List of topics mentioned in the article
}}
```

Every field sits on its own line and has three parts. In the last one, `"topics"` is the name, `List[str]` is the type, and the text after `#` is a comment describing the field.

A colleague now asks for the number of topics as well. She writes one new line in the same three-part pattern and adds it to the structure in the prompt:

```python
"num_topics": int # Number of topics mentioned
```

The edit ends there. The `to_json` schema needs no modification, because it never listed the fields in the first place.

Her project matches all three situations where the flexible approach works well: it is rapid prototyping, the extraction task is simple, and the data requirements change frequently. A critical production task would call for a dedicated schema instead.